**Sending Bedrock requests to a VPC interface endpoint from Java**

A Java application that must reach Amazon Bedrock through a VPC interface endpoint, or any address other than `https://bedrock-runtime.<region>.amazonaws.com`, needs version 3.13.0 or later of the Anthropic Java SDK. Until that release of 2026-11-23, the Bedrock destination was fixed to that regional address. Version 3.13.0 introduced two ways to change it: setting the `ANTHROPIC_BEDROCK_BASE_URL` environment variable and calling `fromEnv()`, or passing the address in code.

```java
BedrockBackend.builder().baseUrl(...)
```

The region configured on the backend still determines how each request is signed, whichever address receives it.